**Our test suite prints pages of output, and it fills up my Claude Code conversation every time. Is there a way to keep all that noise somewhere else, and is it free if I do?**

Hand the job to a subagent, which works in its own context. The verbose output stays in the subagent's context, and your main conversation receives only a summary. The same approach suits fetching documentation and processing log files, which can also consume a lot of context.

It isn't free, though. The requests a subagent makes still count toward your usage. You have two ways to spend less on them: pick a smaller model for a particular subagent, or run every subagent on one model.